New to the API, a developer making a greeting-card verse generator sees a field explaining why Claude "stopped" and assumes something broke. Her code throws away every verse that carries it, which turns out to be all of them.

In the Claude Messages API, `stop_reason` is not an error. It sits in the body of every successful response, that response contains a message, and the value indicates why generation stopped normally:

```json
{
  "id": "msg_01234",
  "type": "message",
  "role": "assistant",
  "content": [{"type": "text", "text": "Another year, another candle..."}],
  "stop_reason": "end_turn",
  "stop_sequence": null,
  "stop_details": null,
  "usage": {"input_tokens": 100, "output_tokens": 50}
}
```

Here `end_turn` means Claude completed the verse naturally, so she can use it. Even `refusal`, when Claude declines, comes from safety classifiers as a normal HTTP 200 response. Failed requests look different: they have a 4xx or 5xx status and contain error details.